"Did one of our drivers type something against the rules?" asks the product manager of a parking-garage assistant built on the Claude API. A record has arrived saying that an Anthropic employee viewed a message, and the developer's report describes every such record as a policy check.

The record is an `anthropic_access` event from Access Transparency, which logs human views of covered content by Anthropic personnel to the Compliance API Activity Feed. Its `reason_code` field answers the question, and here it reads `incident_response`. That code means the content was viewed while Anthropic was investigating an incident affecting the garage company's own organization. A view made as part of a usage-policy or safety investigation carries another code, `safety_review`.

The developer changes the report to branch on `reason_code`, describing `incident_response` rows as views made while investigating an incident that affected the organization.